`user.mcp_elicitation_response` events, the answers to an `agent.mcp_elicitation` in Claude Managed Agents on Amazon Bedrock (beta), show up differently in two places. The session's event list holds only the answer that the service applied. The response to a send-events request holds this event for every answer, even an answer the service did not apply. The object type the service returns is `BetaManagedAgentsBedrockUserMCPElicitationResponseEvent`.